An operations manager is writing a short onboarding note. Her staff use Claude Sonnet 5.5 in a browser, on their phones, in Claude Code and through Microsoft 365, and she assumes each needs its own explanation of why a chat sometimes changes models.

One explanation is enough. Automatic model switching, which re-runs a request flagged by safety checks on another Sonnet model, behaves identically for Sonnet 5.6 and Sonnet 5.5 in Claude on the web, Claude Mobile, Claude Desktop, Claude Cowork, Claude Code, Claude Design, Claude for Microsoft 365, Claude Tag and Claude Science. It's on by default; a switch in the main conversation shows a notice, and the response is labeled with the model that answered.

Her note needs one exception, for developers: the Claude API works differently. Automatic switching isn't active there by default, and API customers must opt into fallbacks and configure them.